Two key-value pairs in the `tools` array are all it takes to give Claude a sandbox for Bash commands and file operations on the Claude API. One pair chooses the version of the tool, and the other is a name that cannot be changed. With the Python SDK:

```python
client = anthropic.Anthropic()

response = client.messages.create(
    model="claude-opus-5-6",
    max_tokens=4096,
    messages=[{"role": "user", "content": "Run code to find the median of [4, 9, 1, 7, 12]"}],
    tools=[{"type": "code_execution_20250825", "name": "code_execution"}],
)
```

The version goes in `type`, and the required value of `name` is `code_execution`.